**Q: Several departments here use Claude Code, and all their telemetry lands in one backend. How can I tell whose usage is whose?**

Label the data with custom attributes. Claude Code reads them from the `OTEL_RESOURCE_ATTRIBUTES` environment variable, written as comma-separated key=value pairs:

```bash
export OTEL_RESOURCE_ATTRIBUTES="department=engineering,team.id=platform,cost_center=eng-123"
```

Give each team or department its own values. By default, Claude Code sends these attributes in the OTLP (OpenTelemetry protocol) resource block and on metric datapoints and events. High-cardinality values on datapoints raise storage cost in the metrics backend. A key that matches one of Claude Code's standard attributes, such as `user.id`, keeps its built-in value in datapoints and events, apart from `client.platform` and the repository attributes.